**Should I have Claude Code research, plan and build a feature all in one long session so it keeps the full picture?**

The YC founders' best practices in Anthropic's November 2025 Claude Code article point the other way. Ambral CTO Jack Stettner advised: "Don't make Claude do research while it's trying to plan, while it's trying to implement. Use discrete prompts and make those into discrete steps." The article recommends starting a new Claude Code session for each major phase and passing forward only the distilled conclusions instead of the entire context history. It says this prevents context contamination and lets each phase focus on its core objective.